**I've got an `AnthropicClient` object in Java. Which method do I call to ask Claude something, and what do I hand it?**

Call `client.messages().create(params)`, passing a `MessageCreateParams` object. In the Anthropic Java SDK you construct that object with its builder, setting the token limit, the user's text and the model:

```java
MessageCreateParams params = MessageCreateParams.builder()
    .maxTokens(1024L)
    .addUserMessage("Hello, Claude")
    .model(Model.CLAUDE_OPUS_5_6)
    .build();

Message message = client.messages().create(params);
```

Here `maxTokens(1024L)` is written as a long literal, `addUserMessage` supplies the prompt, and `Model.CLAUDE_OPUS_5_6` picks the model. The call returns a `Message` holding Claude's reply, whose text lives in the content blocks you get from `message.content()`.